**`claude_chat_deleted` and the delete confirmation envelope**

`claude_chat_deleted` is the `type` value that the Compliance API's Delete chat endpoint returns to a Claude Enterprise organization on success:

```json
{
  "id": "claude_chat_01H5CWunD7RpVJ5bHa8RCkja",
  "type": "claude_chat_deleted"
}
```

Every successful delete in this API responds with a small envelope of the same kind, holding an `id` and a `type` discriminator. Check `type` before treating the delete as confirmed.